On Claude Platform, a message can appear in a Safety Case and still come back as a 404 when an investigator tries to fetch it. One cause is that the message was sent with a user profile, which this kind of credential never reads. The content can instead be found in the Transcript file that Anthropic puts in the workspace's Case bucket, if one exists. The same credential is also confined to messages that a Safety Case of the organization lists. Both restrictions apply to the access token used with Anthropic's beta Safety Cases API.